Fast mode for Claude Fable 5.2 is selected in one of two ways, depending on platform:

- Claude API: set `speed: "fast"`.
- Claude Models on Google Cloud (Anthropic managed): set `speed: "fast"`.
- Claude Models on Google Cloud (Google managed): set `speed: "fast"`. Google Cloud sets the prices here.
- Claude in Microsoft Foundry, for deployments hosted on Anthropic: send requests to a `claude-fable-5-2-fast` deployment and omit `speed`.